Nearly 20 more points at roughly a fifth of the price separated two generations of one model family on a chart-reading task at `low` effort. The earlier generation, Claude Opus 5, reached 49 for $0.16 USD per chart. Claude Fable 5.1, also at `low`, reached 62.5 for $0.15 USD. The top score among the three, 68.7 at about $0.03 USD per chart, belonged to Claude Opus 5.5. Anthropic measured this on Surge AI's Chartography with Claude Managed Agents, and the scores are not comparable to the published leaderboard.